**Direct file access decides the upload input**

If you populate a download's `path` because your browser executor can read the application's files directly, uploads in Claude's browser use tool (`browser_toolset_20260801`) can be identified by filesystem location, through `paths`. Without that access, the application stages files for the browser and refers to them with identifiers of its own design, passed as `document_ids`. Those identifiers need the same limits as filesystem locations: they should resolve to nothing beyond the files staged for this task. Either input, or the two together, can appear in a call to the off-by-default `file_upload` member.